**Q: What does an `/eval-builder` run actually do, and how many times does it review each PR?**

An eval in Claude Code's `/eval-builder` (public beta) runs `/code-review` on every pull request in your test set, which is the saved list of past pull requests. It then checks whether the review reports the bugs that you already know about. To start a run, approve it when Claude offers it.

By default, `/code-review` reviews each pull request three times, at `high` effort. With those defaults, a set of six pull requests means 18 reviews. Running the eval counts toward your usage, and Claude shows the number of reviews before each run.